Terabytes of microscope images sit on a postdoc's Linux workstation, and she has been cutting them into small samples so that Claude can analyze them. The workstation's graphics card goes unused.

For large files, large jobs, or GPUs, Claude Science (beta) lets you connect a server or cluster, by remote control (recommended) or SSH. Her own computer can be connected the same way. With an Apple silicon Mac or a Linux computer connected like this, Claude works with large files where they are and can use the computer's GPU. A Mac needs extra setup for the GPU. A colleague on Windows would connect to Windows Subsystem for Linux (WSL).

On Team and Enterprise, an admin must turn on remote control, and these connection options aren't available to every organization yet. HIPAA organizations can't use remote control and have their own SSH steps.